Before writing any integration code, a platform engineer called Sven wants to see from his terminal how his company's Claude organization scores on its security checks. His first attempt came back with a 400 error.

The Compliance API's security posture endpoint answers one curl call, which sends the Compliance API key as a Bearer token:

```bash
curl https://api.anthropic.com/v1/compliance/organizations/$ORGANIZATION_ID/security_posture \
    -H 'anthropic-version: 2026-10-21' \
    -H "Authorization: Bearer $ANTHROPIC_COMPLIANCE_API_KEY"
```

`$ORGANIZATION_ID` is the organization's UUID. Sven has three causes of a 400 to check. The `anthropic-version` header may be missing or may not name an available version. The URL may carry a query parameter, and the endpoint takes none. Or the Compliance API may not be enabled for the key's parent organization. A 404 would instead mean that the organization doesn't exist, the key cannot read it, or its security controls are not available.